**Q: I typed "claude cookbook" into GitHub search, since I'm sure that's the address Claude Platform points people to. Am I looking in the right place?**

The address that Claude Platform gives for the Claude Cookbook is https://platform.claude.com/cookbook, on the platform site itself. The Cookbook contains replicable code samples and implementations for Claude, meaning code that you can reproduce in your own work. You may be thinking of the Quickstarts, which are the learning resource with a GitHub link: https://github.com/anthropics/claude-quickstarts. Those are a separate offering, made up of deployable applications built with the Claude API. For samples and implementations to replicate, open platform.claude.com/cookbook.